**Getting the `/context` data programmatically in Python**

The usage grid that Claude Code draws for `/context` in an interactive session comes from a payload of token counts plus display fields like `gridRows` and `color`. A Python Agent SDK application can read that payload by calling `get_context_usage()` on its `ClaudeSDKClient`. The object that comes back is a `ContextUsageResponse`.

```python
# usage is the result of ClaudeSDKClient.get_context_usage()
for category in usage["categories"]:
    print(category["name"], category["tokens"], category["color"])
```